A brewery's developer downloads Claude cost for every pairing of claude.ai project and cost code, then sums the rows in a spreadsheet pivot to get one figure per code. The API can do that step.

A project tag is a key and value label on a project. In the Usage and Cost Analytics API, leaving out the `claude_project_id` group-by value gives one total for each value of the tag. In Python:

```python
import anthropic

client = anthropic.Anthropic()

rows = client.beta.organization.analytics.cost.list(
    starting_at="2026-11-01T00:00:00Z",
    ending_at="2026-12-01T00:00:00Z",
    group_by=["tags.claude_project[cost_code]"],
    limit=1000,
)
```

The reverse also works: `group_by=["claude_project_id"]` gives one total for each project. The brewery's own tag key replaces `cost_code`, while `claude_project` stays as written. Usage with no project or no tag value appears under `null`, and each request can cover up to 31 days. These groupings are in beta, for Claude Enterprise organizations with access to project tags.